**Q: Honest curiosity: why throw away the remaining actions after one browser step fails? Some of them might have worked.**

They were planned for a page state that never came about. When the browser use tool (`browser_toolset_20260801`) returns several calls in one turn, Claude, on any supported model such as `claude-opus-5-6`, planned the later ones assuming the earlier ones succeeded. Consider `left_click` on a search box, `type`, then `key` for Enter. If the click fails, the typing and the Enter press rest on a false premise, and they would be acting on a live webpage.

So your code stops, reports the error for the failed call, and answers the rest with `is_error: true` and `Not executed: an earlier action in this turn failed.`